A sales manager has linked several work tools to Claude and wonders what happens on a shared call. Could Claude reach into those tools without asking her? And why does it ask again whenever she speaks a request?

In Claude Meetings, Anthropic's beta feature that brings Claude onto video calls, Claude uses each person's connected tools only with that person's permission. It asks the first time, and a yes applies going forward. Spoken requests are handled differently for now: when someone asks out loud, Claude asks each time, to confirm who's speaking. So during the beta as announced on November 12, 2026, she should expect that check whenever her spoken question calls on her connected tools.